**Showing a hook where symbolic links lead**

When a file path goes through a symbolic link, a Claude Code PreToolUse hook (one that runs ahead of a tool call) can be told the paths that the links lead through. Version 2.1.359 (January 5, 2027) delivered them to command and HTTP hooks in a field named `resolved_paths`, and it restricted the file tool call to opening those paths and no others. The option that gives a hook this behavior is `bindResolvedPaths`.